**Q: I've only got about seven simple hooks in my Claude Code plugin. I assume it's fine to keep them all in one file?**

Yes. The plugin-structure skill from the plugin-dev plugin calls this monolithic configuration and recommends it for 5-10 hooks total, simple hook logic and centralized configuration, so seven simple hooks fit well. All definitions go in `hooks/hooks.json`, keyed by the name of the event that triggers them:

```json
{
  "PreToolUse": [...],
  "PostToolUse": [...],
  "Stop": [...],
  "SessionStart": [...]
}
```

The scripts those hooks run sit alongside in `hooks/scripts/`. The skill's example has `validate-write.sh`, `validate-bash.sh` and `load-context.sh` in that folder.